**Making the inference provider the only required egress**

An administrator who wants Claude Desktop on third-party (3P) to require nothing but the inference provider starts by turning off crash reporting, product analytics, non-essential services, auto-updates, the model catalog, and the Web Fetch domain check. The device also has to stay off the Enterprise Admin Console and leave optional features, such as the built-in browser, unused. A standard install would still need `downloads.claude.ai` at session start. Installing with the offline installer variant eliminates that last Anthropic-operated requirement.